`ant apply` is a command of the `ant` CLI, available in version 1.30.0 or later, that creates and updates Claude Managed Agents resources from files in a repository. It covers agents, environments, skills, memory stores and deployments. The IDs of those resources are recorded in a lockfile named `claude-lock.json`, which the developer commits to the repository.

```bash
ant apply
```